**Older assistants guessed what I meant. Has Claude gotten lazier? I wrote "can you suggest some changes" and it touched nothing.**

That's precision, not laziness. Claude's latest models, including Claude 4.6 and later, are trained to follow instructions precisely, so the verb you pick matters. When a prompt says "can you suggest some changes," Claude will sometimes do exactly that and hand back recommendations, even when you were hoping to see the edits applied. It doesn't happen every time, which is why it can catch you off guard.

These models benefit from explicit direction. If you want the work done, say so with an action verb such as "change" or "make," and if a particular tool should be used, tell Claude to use that tool.